During fuzz testing of a pet-supplies reorder agent built on `claude-sonnet-5-5`, the test harness injects a tab-closing call whose identifier ends in a newline. The executor trims the string, closes the tab, and reports success.

That response is wrong for the browser use tool (`browser_toolset_20260801`). For `switch_tab` and `close_tab`, the API renders the `tab_id` from Claude's call into the result text. The incoming value therefore faces the same limits as identifiers in `browser_state`, the block that reports open tabs: it must be non-empty, at most 4,096 characters, and free of control characters (newlines count) and Unicode line or paragraph separators.

When the `tab_id` in a call breaks one of those limits, the executor should answer with an error result: ordinary error text in `content`, `is_error: true`, and no `browser_state` block.